SEP-1319, the Final Model Context Protocol (MCP) proposal created on 2025-08-08, ranked tight coupling to JSON-RPC as its most critical motivation. That coupling was the primary blocker for defining bindings for other transport protocols. gRPC was the example given, described then as a popular request from the community. Supporting such transports needs a transport-agnostic definition of request and response messages, which the inline structure of the specification made practically impossible.